The connector URL for a Claude Enterprise MCP tunnel depends on the route name, since its subdomain has to match a route. Renaming the route therefore changes the URL. After you swap underscores for hyphens to clear repeated `tls handshake failed` lines in the proxy log, two steps remain: apply the configuration change, and then add the connector using the new URL. Editing the route name alone doesn't finish the job.